**Does access to one Claude model on Bedrock unlock all of them?**

*We're already calling Claude Haiku 4.5 through Amazon Bedrock, so I assumed every other Claude model comes along automatically.*

That assumption doesn't hold, because Amazon Bedrock decides access criteria model by model. Six models are open to every Amazon Bedrock customer: Claude Haiku 4.5, Claude Opus 4.7, Claude Sonnet 5, Claude Opus 4.8, Claude Fable 5 and Claude Fable 5.1. If the model you want for Claude in Amazon Bedrock isn't on that list, open the Amazon Bedrock model access page in the AWS console to read its criteria. You also need model access enabled in your AWS account for each model you intend to call.